**When the proxy supplies the credential (TypeScript)**

Some setups give the Anthropic TypeScript client no credential and let a proxy add it on the way to the Claude API. The client declares this by setting a default header to `null`. Version 0 of the SDK let you pick between two headers, but v1 no longer accepts `"X-Api-Key": null` for the purpose. Code that used it should change to `Authorization: null`.

```typescript
// Accepted in v0 only
const before = new Anthropic({ defaultHeaders: { "X-Api-Key": null } });

// Accepted in v0 and v1
const after = new Anthropic({ defaultHeaders: { Authorization: null } });
```